Before each payment, the office coordinator at a catering company copies the estimated amount from the company's Claude account into a purchase request. Last month the final charge came in higher than the number he submitted, although no seats had been added or upgraded.

Tax is one explanation to check. On a Claude Team plan, the "Projected total" displayed on the organization's Billing page does not include taxes. The coordinator can keep using that figure as the pre-tax amount, but the purchase request should label it that way and leave room for any applicable taxes on top. Tax handling varies by region, as do pricing and currency, so there is no single adjustment that suits every customer. For the current prices in his location, he can visit claude.ai/upgrade.